A news moderation service tracks its own usage to stay under rate limits, counting each call once against the model it asked for. Its numbers drift whenever a backup model steps in after a refusal.

With server-side fallback on the Claude API (beta, header `server-side-fallback-2026-07-01`), limits are counted per attempt. Every attempt that runs counts against its own model's limits, even one that declined. If `claude-fable-5` refuses and `claude-opus-4-8` answers, both models' limits are affected.

Sticky routing, which sends a conversation's later requests straight to the fallback model, changes the tally: such a turn counts only against the fallback model. An attempt blocked by a rate limit consumes no tokens but still counts as one request.

The tracker can read `model` and token counts from the entries in `usage.iterations`, keeping in mind that an attempt running server tools has more than one entry.